**Changing levels from inside the `messages` array**

A chat that moves from small talk to a hard debugging problem may need Claude to work harder from that point on. In the Claude Messages API, a `system` message added to `messages` can establish a new effort level for the turns that follow. Not every model with effort support accepts this, so confirm support for the model in use first. The technique is known as per-message effort.